A small architecture studio had five people using Claude on separate individual accounts, and the office manager had put off moving everyone to a shared company plan because the per-person cost looked too high for a firm that size. On January 28, 2026, Anthropic announced updates to the Claude Team plan aimed at growing teams: it lowered prices and introduced an annual discount for premium seats, the higher-usage seat type. Anthropic described the goal as making the Team plan more accessible, and the changes took effect the same day. The new figures were $20 per month for a standard seat with the annual discount ($25 billed monthly) and $100 per month for a premium seat with the new annual discount ($125 billed monthly). For more detail, Anthropic pointed customers to its Help Center.